Sometimes the Claude GitHub App, which Claude Tag uses as Claude's GitHub identity, has an installation request that a GitHub organization owner hasn't approved yet. The approval happens on github.com, and the **Review permissions** control at claude.ai/admin-settings/source-control leads there. An admin investigating why Claude can't reach a repository can recognize this situation by the status in the **GitHub** section, which reads **Needs permissions** instead of **Connected**.